When Python fails to import from `claude_agent_sdk`, the module of the Claude Agent SDK, three things deserve a look. Running `pip install -r requirements.txt` makes sure the project's dependencies are in place. A project that relies on a virtual environment needs that environment activated. Finally, `pip show claude-agent-sdk` tells you whether the SDK itself is installed. This checklist is the fix for "Python import errors" in the README of the Agent SDK Development Plugin (agent-sdk-dev) in anthropics/claude-plugins-official.